**Ruby SDK rejects a dictionary field that Python sent happily**

*Same structured outputs model in two services. The Python one sends its `dict` field to Claude with no complaint, and the Ruby one throws. Ruby bug?*

No, that's how the Ruby SDK is meant to behave, and the Java SDK does the same. A map, dictionary, or record type lists no keys, and both SDKs raise an error for it.

The quiet Python call isn't really working either. The Python and TypeScript SDKs send such a field as an object with empty `properties`, and Claude can only return `{}` for that. Fix both services: list the keys as fields if you know them, or use an array whose items each have a `key` and a `value` if you don't.